Reporters at a regional newspaper are waiting for Claude to search the photo archive. The developer's connection test resolves names and opens a socket, then stops at the encrypted handshake. She remembers that the office sends web traffic through an appliance that decrypts and inspects it.

That appliance decides the fix. In a Claude Enterprise MCP tunnel, the tunnel client's `doctor` command includes a TLS check, and a failure there has two branches. If a forward proxy intercepts TLS, the remedy is the one for the error `certificate signed by unknown authority`. If no such proxy is in the path, the firewall is what to check.

The newspaper's appliance is an intercepting forward proxy, so she takes the first branch. On Docker Compose, this command runs the checks from the deployment directory:

```bash
docker compose exec tunnel-client /tunnel-client doctor --config /etc/tunnel-client/config.yaml
```